A podcast producer wants an address for a new show and is curious which tools an AI assistant would have available for finding and buying it through Muumuu Domain, the registration service run by GMO Pepabo.

The MuuMuu Domain plugin in the Claude marketplace has four tools for this side of the work:

- `search-domains`
- `quote-domain-purchase`
- `purchase-domain`
- `get-domain-purchase-status`

They line up with what GMO Pepabo says the plugin does: search for available domains, compare pricing and start a purchase in conversation. Despite the name `purchase-domain`, no card is charged from the chat. The connector returns a secure checkout link, and the producer would complete payment with 3-D Secure on muumuu-domain.com.